**Q: My teammate says the feasibility prompt in the Claude Code Migration Kit runs our test suite to see where things stand. Is that right?**

No. The feasibility prompt (`prompts/00-feasibility.md`) in Anthropic's Claude Code Migration Kit rules out test runs, along with any edits to the codebase under survey. It is read-only toward that repository. Commands that only read, such as grep, git log and line counts, are fine.

One build is allowed, plus the typecheck if that is a separate command, and its purpose is to time the current build as a baseline. The step may write in exactly one way: appending to `migration/cost-log.tsv`, the log where it records its own line of time and token figures.